Memory write calls to the Claude API already fail with 403 from a `limited` cloud sandbox in Claude Managed Agents (beta). The affected operations are creating, updating or deleting a memory store, creating, updating or deleting a memory, archiving a memory store, and redacting a memory version. The status is the same for a key from the session's organization and for a key from another organization, and it applies before December 14, 2026, unlike the errors that are staged from that date.